**Questions and answers on Claude Code 2.1.334 (December 1, 2026)**

*How do I turn off the account email check?*
Disable the Privacy plugin. In this release the check began refusing your git email as a client's identity as well, and it started running with an API key, Bedrock or Google Cloud's Agent Platform.

*Where can I watch or stop a background command in VS Code?*
In the new look of Claude Code in VS Code, use the Show output link, which was added to open live output and Stop. Background rows began naming their command, and monitor events showed the caught line.

*Why do I see fewer models and connectors in the VS Code new look?*
They were folded. Older models went under "More models", and claude.ai connectors you never connected went behind one row.

*Must a cloud session be running before I open one of its files?*
In Claude Code on the web, Open file in the Changes pane and file links in the chat became able to start a session that wasn't running and open the file afterward.

*Slack says "Your Claude connection expired", and the link has lapsed. What now?*
Press Reconnect Claude account. Claude Tag was improved so that doing this after the link expired could also get you a new link in a private reply.

*Can I see the review level of a repository covered through its GitHub organization?*
Yes. Code Review settings began showing it in the Repositories table, which also opened to repositories you add.